**We don't ship a chatbot ourselves. One product resells Claude API access through a gateway, and the other lets customers build their own agents. How are these classified?**

Both are promptable offerings. Claude Platform classifies what you build on Claude as promptable or non-promptable according to what your end customers can do, and these two products are typical promptable cases.

With a model gateway or resold API access, end customers send their own prompts and get Claude's responses passed through to them. With an agent or app builder, end customers write instructions for agents of their own and get whatever those agents produce. In each product, the customer supplies the prompts or instructions, so the absence of your own chatbot doesn't move either one into the non-promptable class.